**`run_session_store_conformance` and the store-backed helpers**

`claude_agent_sdk.testing.run_session_store_conformance` is a conformance test harness that version 0.1.64 of the Claude Agent SDK for Python added for authors of third-party `SessionStore` adapters. A `SessionStore` adapter is an implementation of the SDK's session storage protocol, and the harness was released with 13 contracts. The same version introduced 9 async helper functions that work against a store, among them `list_sessions_from_store`, `get_session_messages_from_store` and `fork_session_via_store`.